Property managers using a building energy assistant want to reopen yesterday's chat, including chats that crashed during a slow usage analysis. The developer built on Anthropic's Python async tool loop tutorial for the Claude Messages API and assumed its shutdown code told Claude about the interrupted analysis.

It doesn't. The cleanup step, `end_running_calls()`, makes no API request. It only writes into `messages`, the local conversation history: final results that were never sent, and a `failed` result for every call it stopped. The tutorial's program then exits and throws `messages` away.

Those results count only when the conversation is sent again. An application that resumes chats should therefore save `messages` immediately after the cleanup has ended the calls, and should do so whether the loop finished normally or failed.